**If I ask Claude to set monitoring thresholds in Better Stack, that falls under the plugin's chart-alerts skill, correct?**

Correct. In the Better Stack plugin for Claude, chart-alerts is the guide for creating and managing Better Stack chart alerts, and configuring monitoring thresholds is one of the three kinds of request it is meant to be loaded for. The other two are a request to set up alerting and a request to create alerts on charts. Because the skill covers managing alerts as well as creating them, its scope extends past the first setup.